**Q: A customer sent us their own data processing agreement, and we're the ones handling their data. How does the dpa-review skill approach that?**

The dpa-review skill, part of the privacy-legal plugin in Anthropic's claude-for-legal repository, has Claude run what it calls a defensive review when your company is the processor. Its premise is that a customer's DPA (Data Processing Agreement) tries to push operational burden onto the processor. Claude compares each of the customer's asks with your team's DPA playbook, kept in the plugin's config CLAUDE.md. When an ask lands outside the playbook, the skill says to push back to the team's standard position and to be ready to retreat to the acceptable position. The result is a draft for attorney review.